Searching her codebase for a kill switch, a developer at a ferry operator wants one control that stops every company agent from calling outside services such as the tide feed and the crew scheduler. Her agents run on Claude Managed Agents (beta) and reach those services as Model Context Protocol (MCP) servers, which expose external tools through a standardized protocol.

The control she wants is a Console setting. An organization admin can turn off the MCP connector in the Claude Console, and the choice applies at the organization level. It affects Managed Agents sessions that use MCP servers: creating a session for such an agent fails, and sessions that already exist carry on without their MCP tools. Her step is therefore to ask an admin to change the setting. If the company ran its agents on Amazon Bedrock, this route would be closed, because that Console setting is not available there.